**I run B2B campaigns and target heavily by role. Which LinkedIn features does the Social Ads by OG plugin for Claude reach?**

LinkedIn is handled by the plugin's `linkedin-ads` component. For role-based work, its marketplace listing mentions targeting by job title, function, seniority, industry and company. On the structural side, it covers campaign groups and campaigns, with campaigns glossed in the listing as ad sets. For content, it names Company Page posts and dark posts, sponsored content, and text ads. New LinkedIn campaigns created through Social Ads by OG start as drafts.